Resumable Messages (beta), when enabled on a request in a Claude API message thread (also beta), brings its own steps for three stops: `max_tokens`, `server_timeout` and `pause_turn`. The ordinary thread procedure for `pause_turn` is a continue request from the paused response's `id` with `"messages": []`. Don't assume that procedure carries over to such a request. Follow the Resumable Messages guidance on message threads instead for any of the three stop reasons.